To keep everything in one place, a driving school's developer put the lesson-booking server into the same `docker-compose.yaml` as the containers that link it to Claude. Now she wants to change a setting while instructors keep asking about their schedules.

For a Claude Enterprise MCP tunnel, the no-gap Docker Compose change starts a second project from the same directory, and it permits just three services in `docker-compose.yaml`: `setup`, `mcp-proxy` and `tunnel-client`. Her booking server is a fourth service, so this install doesn't qualify, and she must deploy the change with a gap, during which the host takes no new requests until open calls end and the new tunnel client connects.

The service list is one of four conditions. The others are room below the tunnel client limit, no `name`, `networks`, `ports`, `container_name` or named volume, and MCP servers that don't use the first project's Docker network.